**I pushed a fix to a `SKILL.md` while my Managed Agents session was running, and I expected it to hot-reload. Why is the agent still on the old one?**

Repository skills don't reload. Claude Managed Agents scans `.claude/skills` once, at session start, using the repository state checked out at that moment. That state is the branch or commit given in the `github_repository` resource's `checkout`, or the default branch when no `checkout` is set.

Commits pushed mid-session are not picked up, so start a new session to get the updated skill. Check which state the new session will use as well: your fix has to be on the checked-out branch or contained in the checked-out commit to be scanned.